**An alternative to putting a tag value in the query string**

*Filtering by project tag in the Usage and Cost Analytics API writes the value into the URL. Is there a way to get the same numbers without that?*

Yes. Group by the tag, then pick out the rows for the value you want:

```
group_by[]=tags.claude_project[cost_code]
```

The value isn't in the URL, so it stays out of request logs. Two caveats apply. The key, `cost_code` here, is still in the URL. Also, the request now falls under the limits on grouping by project tag, which filter-only requests avoid. For example, with `time_bucket_width` at `1d` or not set, the longest range is 31 days, or 3 days if you also group by a dimension such as `model`. This is a beta feature (header `analytics-usage-cost-2026-08-24`).